Two health-related conditions limit who and what can use Anthropic's customer-controlled retention program on Amazon Bedrock. Traffic containing protected health information (PHI) is excluded, even when the company has signed a Business Associate Agreement (BAA) with its cloud provider. A company whose BAA is with Anthropic cannot currently get the program for its organization on Amazon Bedrock at all. Both rules belong to Enterprise Frontier Safeguards (EFS).